A freelance integrator, Tomasz, maintains admin scripts for several client companies that use Claude. One script relabels access groups, and a new client has asked whether it will work for them too. Before quoting the job, he needs to know who can use the calls behind it.

The deciding question is the kind of organization the client has. The RBAC Groups API in the Claude API is available to Claude Enterprise organizations only. That limit covers Update RBAC Group, the endpoint his script calls to change a group's name:

```
POST /v1/organizations/rbac_groups/{rbac_group_id}
```

If the client is a Claude Enterprise organization, Tomasz can offer the script, noting that groups provisioned by an identity provider (source type `"scim"`) cannot be modified via the API. If the client is not a Claude Enterprise organization, the RBAC Groups API is not available to it, and the renaming script does not apply.